**Following an external invitation to an artifact**

A member of a Claude organization can invite someone outside it, by email address, to open an artifact. The Claude Compliance API reports each stage of that invitation through `GET /v1/compliance/activities`, the endpoint that lists an organization's compliance activities. Four activity types cover the stages, and all four are recorded in the organization of the artifact's owner.

The story begins with `claude_artifact_invite_created`, written when a member invites an outside email address. Re-inviting the same address produces this type as well. If a member later changes the invitation's access level, the feed shows `claude_artifact_invite_role_updated`, and it does so whether the invitation is still pending or has already been accepted. Withdrawing the invitation produces `claude_artifact_invite_revoked`, and the withdrawal removes any access the invitation had granted. In these three types the actor is the member who took the action.

The fourth type, `claude_artifact_invite_accepted`, describes the outsider's step. It means the person signed in with a verified account, accepted the invitation and can now open the artifact. The field `invitee_user_id` identifies who accepted.

One request can collect the whole sequence by using the `activity_types[]` filter:

```http
GET /v1/compliance/activities?activity_types[]=claude_artifact_invite_created&activity_types[]=claude_artifact_invite_accepted&activity_types[]=claude_artifact_invite_role_updated&activity_types[]=claude_artifact_invite_revoked
```

Two neighbouring types complete the picture. An update to an artifact's sharing settings appears as `claude_artifact_sharing_updated`, which is kept apart from `claude_artifact_published`, the record of a new version. A view of the artifact appears as `claude_artifact_viewed`, so acceptance of an invitation and viewing of the artifact are reported under different types.